Every push to a branch of a Claude-powered subtitle translator starts a fresh CI job that tries one prompt change and scores it. The job passes, the runner is torn down, and the transcripts that explain the score disappear with it.

In Claude's eval hill-climbing loop, the cycle of running an eval, changing the app and running again, each round's record lives in a `vN/` directory: `change.patch`, `results.jsonl`, `summary.json` and the `traces/` transcripts. When the session or machine is ephemeral, as a CI runner or a remote session is, each round's `vN/` should also be copied to storage that survives it. The copy is in addition to the normal write, and it is made for each round. For the subtitle pipeline, that means a step that copies `v1/`, `v2/` and later directories off the runner before it shuts down.